Each morning a graduate student opens a new agent session on her lab's data dashboard and has to explain again where yesterday's work stopped. The example CLAUDE.md for Claude Code in Anthropic's repository anthropics/cwc-long-running-agents handles this with a file named `PROGRESS.md`. It tells Claude to read `PROGRESS.md` before doing anything else, because the file is the handoff note from the previous session. On the first run there is nothing to read, so the instructions say to create the file at that point with four sections and leave them empty:

```markdown
## Done

## In progress

## Next

## Notes
```

Once the student has these conventions in her project, the record of finished work, current work, next steps and notes lives in a file that each session is told to open first.